`changed_validated` gives the first changed path in a Claude Messages API request whose replayed thinking block failed the preserved-thinking prefix check. Its companion `pattern` describes the shape of the edit, using the same words as the request-diff script `prefix_diff.py`. Both are fields of `anthropic-thinking-prefix-mismatch`, a response header that Anthropic has not published and may change without notice, and both are hints only. They are filled in for thinking blocks created by your own organization; for any other block the header carries just the bare fact.